To join or start a meeting, a macOS Meeting SDK app has to know which meeting it is addressing. That identifier is available from three places: the Zoom invite, the Zoom web portal and the Meetings API. In the Zoom plugin for Claude, kept in the knowledge-work-plugins GitHub repository, the macOS Meeting SDK environment variables reference stores this identifier in `ZOOM_MEETING_NUMBER`.